The Rust SDK for the Claude API, Anthropic's software development kit for building with Claude in Rust, uses typed requests and typed responses. Beyond typing, it supports five further capabilities: streaming, structured outputs, retries, pagination, and tracing with OpenTelemetry. Anthropic listed these features when it announced the SDK's public beta on December 16, 2026.